**Q: Why didn't Rocket Money just give one orchestrator a set of tools for Rowan, like many teams do?**

Because of its accuracy bar. Aaron Dignan, Rocket Money's VP of Product & AI, acknowledged to Anthropic that it is much more common to use a simple harness, give the orchestrator (the coordinating agent) a bunch of tools, "and cross your fingers." Rocket Money works in finance, though, and Dignan said its accuracy needs to be 100%. The company therefore built what he called a blueprint and a harness that is a little unusual for Rowan, its Claude-based financial assistant. When the team doesn't get the output it wants, he said, it can trace the failure to a specific classifier or a specific call and fix it for everyone.